`/workspace` files of sessions created since the backup don't survive a database restore of self-hosted Claude Managed Agents. They are deleted permanently at the step that starts the sandboxes, and having idle cleanup turned off doesn't prevent it. To keep any of them, copy the files before that step, saving a `.tar` file for each session that matters to you.